When iMessage texts are meant to reach Claude Code but the plugin's server has not connected after installation, the relaunch step may be what is missing. The server won't connect unless the session was started with the `--channels` flag naming the plugin:

```sh
claude --channels plugin:imessage@claude-plugins-official
```

This follows the in-session install command, `/plugin install imessage@claude-plugins-official`, which needs no environment variables. After relaunching, the user checks that `/imessage:configure` tab-completes. Both steps belong to the setup of Anthropic's iMessage plugin.